No coding skill is required, and neither is any knowledge of what an "agent" is or how one gets built. That is how Anthropic's Austin Lau describes the entry requirements for the product he recommends to non-technical knowledge workers, meaning people whose days consist of emails, decks, spreadsheets, docs, meetings and summaries. The product he is describing is Claude Cowork.